**claude.ai isn't applying the marketplace policy deployed to machines**

An administrator may notice that Claude Code respects the organization's plugin marketplace rules while claude.ai pays them no attention. The explanation is where the rules live. A managed settings file, an OS-level policy, or any other managed source besides the claude.ai admin console is read by Claude Code and never by claude.ai. For claude.ai to check `strictKnownMarketplaces` and `blockedMarketplaces` when marketplaces are added from git repositories, they have to be set in the admin console.